The Anthropic Terraform provider (`anthropics/anthropic`) offers no resource block for a Managed Agents session, so a configuration can't declare one. Terraform's part is to supply the inputs: output the values that the session needs, which are the agent's `id` and the `environment_id` at minimum, and use them in a call to the SDK's method for creating a session. When sessions should start on a schedule, the mechanism to use instead is a scheduled deployment.